**Q: Picked a folder on claude.ai for a Claude Code session and it never launched. The title now starts with "Couldn't start —". How do I get going?**

Read the title first: if it names a fix, follow that fix. If it names none, start a new session and don't pick a subfolder this time. The same two steps cover the other form of this failure, where Claude Code shows `Didn't start session <id>` followed by `(its folder was picked on claude.ai)`. For the title form, the advice applies when the title begins with `Couldn't start —` and mentions a picked folder.